**Q: With 1M context in Claude Code, when should I still open a new session?**

Anthropic's general rule of thumb, from its April 15, 2026 session management guide, is to start a new session when you start a new task. A 1M context window makes longer tasks more reliable, such as building a full-stack app from scratch, but context rot may still occur. Context rot is the decline in model performance as context grows.

Related work can be an exception, because some of the existing context may still be needed. The guide's example is documenting a feature you just implemented. A new session is possible there, but Claude would have to reread the files, which is slower and more expensive.